**Q: At this price, Claude Max is unlimited, right?**

No, the Claude Max plan has usage limits, and there are three of them. The first is a five-hour limit. The second is a weekly usage limit that applies across all models. The third is a separate weekly limit for Fable. Beyond these, additional limits may apply so that Anthropic can manage capacity and keep access fair for all users. At its discretion, Anthropic may limit usage in other ways, for example through weekly and monthly caps or limits on model and feature usage. Anthropic also doesn't guarantee uninterrupted service.